Looking at traffic for a sailing club's crew roster, a volunteer developer sees an identifier that matches nothing in the club's Claude Console app and suspects a misconfiguration:

```text
https://auth.example.com/authorize?response_type=code&client_id=CLAUDE_CLIENT_ID&...&idp_hint=claude
```

Nothing is wrong. A connector that supports signing in with Claude (beta) deals with two client IDs. The URL above is Claude's request, which goes to the roster's authorization endpoint and asks for access to a sailor's account. `CLAUDE_CLIENT_ID` stands for the client ID that the roster's own server uses for Claude. The other ID belongs to the developer's OAuth app, the one set up in the Claude Console for signing people in with Claude. The two are different, so the `client_id` in Claude's request isn't the OAuth app's client ID.